An architecture firm is leaving Claude Enterprise so that Claude runs through its Google Cloud project. Tomás, the systems administrator, drafts a plan with one big step: transfer all sixty employees' chats from a central server over a weekend. He can't find any control that does this.

A move to Claude Desktop on 3P (Claude Desktop routing inference through a third-party provider the organization configures) has two parts, and the second belongs to the users. First, the organization deploys Claude Desktop on 3P. Second, each user copies their own history into it by running a one-time import on their own computer. Chats and projects come over in that import, but uploaded files don't.

Tomás rewrites the plan. His team handles the deployment and turns on import, and each architect opens Settings > Import & export in Claude Desktop and clicks "Import…".